**Which Claude models are deprecated but not yet retired?**

*I'm cleaning up configs for our Claude API services. Which model names still respond but are officially on the way out?*

Anthropic lists two models as Deprecated, the state for a model that remains functional but is no longer recommended:

| API model name | Deprecated | Retirement date |
| --- | --- | --- |
| `claude-opus-4-5-20251101` | November 23, 2026 | January 22, 2027 |
| `claude-mythos-preview` | June 9, 2026 | To be announced |

Search your configs for `claude-opus-4-5` too, because the Claude Opus 4.5 retirement includes that undated ID. Its recommended replacement is `claude-opus-5-6` or `claude-opus-5-5`. On Microsoft Foundry, Azure subscriptions that sent requests to Claude Opus 4.5 before January 22, 2027 have until February 22, 2027. Partner-operated platforms such as Amazon Bedrock set their own dates.